`TaskCreateOutput` is the TypeScript name, in the Claude Agent SDK, for the structured output of the `TaskCreate` tool. It is the object found in `tool_use_result` on the user message that carries the call's `tool_result` block. It wraps a `task` with an `id`, a `subject` and an optional `description`. The Python SDK delivers the same shape as a plain dict.

```typescript
// TaskCreateOutput
// { task: { id, subject, description? } }
```